**Pairing session: renewing an MCP tunnel certificate on Helm**

Priya and Tom run a Claude Enterprise MCP tunnel installed with Helm under the name `mcp-tunnel`. The stack's setup component issues its server certificate, which has expired.

**Tom:** Can I go straight to renewal?

**Priya:** Check the last setup run first. If it failed, run setup again before renewing. On Docker Compose there would be an earlier step: recreate the data directory if all of `data/` is gone, which Docker can report as `bind source path does not exist`.

**Tom:** Setup finished cleanly. What starts a renewal on demand?

**Priya:** A one-off Job made from the renewal CronJob:

```bash
kubectl -n mcp-tunnel create job renew-now --from=cronjob/mcp-tunnel-cert-renew
kubectl -n mcp-tunnel wait --for=condition=complete job/renew-now --timeout=120s
kubectl -n mcp-tunnel logs job/renew-now
kubectl -n mcp-tunnel delete job renew-now
```

**Tom:** Suppose the log had told us to run setup.

**Priya:** Then we'd ask who created the certificate authority, the CA. If the setup component did, setup needs a new token. If we did, we rerun setup without one. Either way we'd repeat the renewal, which skips when setup has already issued a new certificate.

**Tom:** It renewed, but one pod is still in `Init`.

**Priya:** Delete each pod in that state, so it restarts with the new certificate.

**Tom:** Are we finished?

**Priya:** One job remains. Renewal is meant to happen daily, and something stopped it. Read the logs of the CronJob's failed Jobs, then check the `cert-renew` rule in the egress policy. A Docker Compose team would check its renewal schedule instead.

For a research preview tunnel, these steps need release 3.0.0 or later.